**`ErrorObject` types in errored Message Batch results**

`ErrorObject` is the nested error inside an errored Claude API Message Batch result, the kind whose `type` is `"errored"`. Its own `type` field gives the broad category of the error and has nine possible values:

- `invalid_request_error`
- `authentication_error`
- `billing_error`
- `permission_error`
- `not_found_error`
- `rate_limit_error`
- `timeout_error`
- `api_error`
- `overloaded_error`